# Avoiding a shutdown with no settings ready on the other side

During a rehearsal, a developer at a greenhouse-monitoring startup stopped her agent stack and only then noticed that the new release's folder had no settings file. She wants the real upgrade of self-hosted Claude Managed Agents on Docker Compose to catch that mistake before anything goes offline.

The standard stop command includes that guard. Run it from the old Compose directory:

```bash
ls "<new-directory>/.env" && docker compose down
```

Replace `<new-directory>` with the full path of the `compose` directory in the new release's archive. The `ls` part checks that the new `.env` file exists, and the old stack is stopped only when it does.

Leave the command as written and never add `-v`, since that option deletes the database. By this point the sandboxes should be stopped and the database backup complete.